Every time his new hire wants something from Claude, sales manager Derek pastes the question into Slack under his own name. He assumes she can't ask directly because nobody gave her a Claude login.

With Claude Tag, the product that responds to `@Claude` in Slack, that relay is unnecessary by default. Mentioning Claude in a channel doesn't require the sender to have a Claude account or seat, so anyone in the workspace can use it. The new hire can type `@Claude` and her question in a channel where Claude is active.

One exception applies. An organization can limit who uses Claude through the member access setting, and members outside the restriction are declined. If she gets a message about permissions or access, Derek should raise that setting with the admin who manages their Claude account at claude.ai.